An operations coordinator at a company with engineers in California, England and Japan had to block out calendars for spring 2026. Staff in each office wanted to keep a day free for Anthropic's developer event nearest to them, and she needed the exact days.

Anthropic published the schedule for Code with Claude, its full-day developer conference, on March 18, 2026:

- San Francisco: May 6, 2026
- London: May 19, 2026
- Tokyo: June 10, 2026

San Francisco was scheduled first, London followed later in May, and Tokyo came last, in June. No two cities shared a date, so each office needed its own calendar hold. She had reason to mark the holds as tentative for in-person attendance: Anthropic said space was limited in all three cities, with attendees to be chosen by random drawing and applicants notified in early April.